Step 2 of `hiring-review`, a skill in Anthropic's employment-legal plugin (claude-for-legal repository), checks whether a hire is exempt or non-exempt. It uses three tests. Salary basis asks whether the person is paid a fixed salary regardless of hours. Salary level asks whether pay is above the applicable federal and state thresholds. The duties test asks whether the role actually involves the exempt duties. Claude is told to flag an offer that says exempt when the role description does not support exempt duties, because "Misclassification is expensive."